**Q: I figured `data/end_to_end_results.json` in the Claude RAG cookbook was fixed reference data that stays put when I run Promptfoo myself. Right?**

Wrong on the second part: re-running the Promptfoo eval overwrites that file. In the July 2024 Claude Cookbook guide "Retrieval augmented generation", the checked-in `data/end_to_end_results.json` is a recorded run of Promptfoo, the open source LLM evaluation toolkit. It compared two models:

- Claude 3 Haiku, labeled "Haiku: T-0.0"
- Claude 3.5 Sonnet, labeled "3.5 Sonnet: T-0.0"

After a re-run, the file holds results for the models listed in `promptfooconfig_end_to_end.yaml`, so check that config to see what you are comparing. Copy the JSON file first if you want to keep the recorded numbers.